**Our team already uses Fullstory. Am I right that there's a plugin that lets Claude pull information from it directly?**

Yes. The Claude plugin marketplace lists a plugin named Fullstory, and its job is to connect Claude to Fullstory. According to the listing, the connection lets Claude query three kinds of information: behavioral analytics, session replays, and customer experience insights. In other words, with the Fullstory plugin installed, Claude can put queries to Fullstory about any of those three areas. The marketplace listing sums up the purpose in a single sentence: "Connect Claude to Fullstory to query behavioral analytics, session replays, and customer experience insights."